**Q: I've paged through the Compliance API Activity Feed for our Claude Console organization looking for Security posture entries and found zero. Is my filter broken?**

An empty result is expected here, whatever the filter does. The Activity Feed records no Security posture activities for a Claude Console organization. It also records none for an organization on any plan other than Claude Enterprise.

Those activities describe attestations, the statements that people record about security controls on the Security posture page in claude.ai. The feed records them for an organization that is on Claude Enterprise, has Security posture available, and has a parent organization with the Compliance API enabled. The results endpoint isn't a fallback, because it returns 404 for Console and non-Enterprise organizations.